Choosing which Claude model answers a request in Rust is done with a typed value. With the beta Anthropic Rust SDK, a request for `Model::ClaudeOpus5_6` reads:

```rust
let params = MessageCreateParams::builder()
    .model(Model::ClaudeOpus5_6)
    .max_tokens(1024)
    .messages([MessageParam::user("Hello, Claude")])
    .build();
```

To bring these names into scope along with the client, the file starts with `use anthropic::{Client, types::messages::{MessageCreateParams, MessageParam, Model}};`, which places the three request types in the `anthropic::types::messages` module.